**35 tool calls, all kept in context**

Five support tickets at seven tool calls apiece add up to 35 or more tool calls for an agent running on `claude-sonnet-4-6`. If nothing compresses the conversation, the classifications, knowledge base results and drafted responses all accumulate. When the agent reaches ticket #5, it still carries the full details of the 4 tickets before it. This run is the baseline without compaction in the Claude Cookbook's November 24, 2025 recipe on automatic context compaction in the Anthropic Python SDK.